An organization administrator at a logistics firm keeps an Admin API key in his setup scripts. He pastes it into a new script meant to make Anthropic trust the company's identity provider, and the request does not go through.

The credential is the problem. The Claude API's beta Create Federation Issuer endpoint, `POST /v1/organizations/federation_issuers`, registers an OIDC issuer for workload identity federation, and it does not accept Admin API keys. It requires an OAuth access token that carries the `org:admin` scope.

Such a token comes from one of two places. The administrator can sign in with this command:

```bash
ant auth login --scope org:admin
```

Alternatively, the token can come from a workload identity federation rule. He then sends it in the request's `Authorization: Bearer` header in place of the Admin API key.